**Timing the GKE upgrade that can stop unmigrated sandboxes**

Self-hosted Claude Managed Agents sandboxes that are still on the `v1alpha1` Agent Sandbox API can stop working after a particular GKE upgrade, according to a warning from Google. The safer course for a cluster running the `cma-sandboxes` Helm chart is to trigger the upgrade yourself during a period with few active sessions. Afterwards, check `kubectl api-versions | grep agents.x-k8s.io`, and migrate to `v1beta1` the moment both versions appear. The warning covers any upgrade to GKE 1.36.3-gke.1767000 or later.